A MAY statement in a Model Context Protocol (MCP) proposal can be left out of the `sep-NNNN.yaml` requirement mapping, but stronger keywords cannot. Each MUST, MUST NOT, SHOULD or SHOULD NOT in the Specification section, along with SHALL, REQUIRED and RECOMMENDED from RFC 2119, has to appear as a row. A SHOULD-level check that does not pass shows up as a warning instead of a failure. Meeting this row rule is what makes a traceability file complete under SEP-2484, created 2026-03-27.